**Q: Tools and data outside the filesystem: covered in "Claude Code: Advanced"?**

Yes. The topic titled "Claude wired into your world" in Anthropic's "Claude Code: Advanced" workshop addresses this through MCP servers, which connect Claude to tools and data that it can't see from the filesystem. The topic goes beyond MCP servers as well. It also covers the plugins and the GitHub app that Anthropic considers worth installing on day one. It is one of four topics in the 90-minute session, next to context, guardrails and agent orchestration.